**Anthropic Python SDK 2.24.0**

Version 2.24.0 of the Anthropic Python SDK was released on 2026-12-21. It added two models, `claude-opus-5-6` and `claude-sonnet-5-6`, along with the `schema_enforcement_failed` stop reason and thinking titles, which arrived in beta. The release also added support for Academy enrollments. On the client side, the Google Cloud client began accepting `webhook_key`.